**Diagnostic Questions and the Eedi plugin for Claude**

A math question can be marked right or wrong, and that mark records whether the student reached the expected answer. Eedi presents its questions as doing more than this. It calls them Diagnostic Questions, and its listing in the Claude marketplace on claude.com says that they "go beyond right and wrong to reveal student thinking and deepen insights." In that description, the point of a Diagnostic Question is what it shows about how a student is thinking, in addition to whether the answer was correct.

Eedi reaches Claude as a plugin, meaning an entry in the Claude marketplace that a user can add to Claude. The listing carries an "Add to Claude" link and sums up the plugin's purpose in one line: "Access Eedi's high quality math questions." The phrase "high quality" is the listing's own characterization of the questions.

Three uses of the plugin are named on the listing. The first is quickly finding questions that are aligned to the user's topics and standards. The second is building sets of quizzes. The third is revealing student strengths and misconceptions, a misconception being a mistaken idea that a student holds about the material. This last use connects directly to the claim made for Diagnostic Questions, since both concern what a student understands and not only the score the student received.